Processes, systems and teams are linked together in what Within calls the process index knowledge graph. To explore that graph, or to run queries on an organization's processes from an AI assistant, a user relies on a link to their Within workspace. The Claude marketplace listing for the Within plugin names that link the Within MCP.